**`/effort high` after the default effort change in Claude Code 2.1.359**

`/effort high` sets Claude Code's effort level to high. It became the way to keep the old level after version 2.1.359 (January 5, 2027) lowered a default from high to medium, matching current models. The new medium default applied to Mythos Preview and to model names that Claude Code doesn't recognize, for example gateway aliases and Foundry deployment names. To stay on high with those models, run:

```
/effort high
```